Nadia, who looks after her team's developer machines, gets a ticket: an engineer saved fullscreen as his preference, yet Claude Code keeps opening in the classic display. She finds `CLAUDE_CODE_DISABLE_ALTERNATE_SCREEN=1` in his shell profile.

Claude Code chooses between the classic renderer and fullscreen rendering (a research preview) by taking the first rule that matches, and environment variables are checked first:

1. `CLAUDE_CODE_DISABLE_ALTERNATE_SCREEN=1` or `CLAUDE_CODE_NO_FLICKER=0` gives classic.
2. `CLAUDE_CODE_NO_FLICKER=1` gives fullscreen.

Both rank ahead of a saved `tui` setting, which explains the ticket. Adding `CLAUDE_CODE_NO_FLICKER=1` wouldn't help while the first rule matches, so Nadia removes the variable.

This ordering has two exceptions: attached background sessions render fullscreen, and other sessions in screen reader mode use classic.